Two is the most active CA certificates that a single MCP tunnel on Claude Platform (research preview) can hold at the same time. When one is registered, its fingerprint and expiry show up in the certificate list, and the slot count in the section header increments. Both changes happen on the tunnel's detail page in the Claude Console, in the **Certificates** section, once you click **Add certificate** with the certificate provided.